**Why does Claude follow instructions and hold a conversation, when a pretrained language model is only taught to predict the next word?**

Part of the answer is reinforcement learning from human feedback, abbreviated RLHF. Pretraining leaves a model able to continue text, but such a model is not inherently good at answering questions or doing what it's told. RLHF is a training technique applied to an already pretrained model so that its behavior lines up with what people prefer. Following instructions more effectively is one thing it can teach, and acting more like a chatbot is another. Anthropic used RLHF on Claude to make it a more helpful assistant, and it has published a paper on the technique at https://arxiv.org/abs/2204.05862.